The Anthropic API's web search tool, launched on May 7, 2025, has developer tools and productivity among the use cases Anthropic listed for it. Under developer tools, Anthropic described enabling Claude to reference the latest API documentation, GitHub releases, and technology updates. Under productivity, it described building agents that incorporate the latest company reports, competitive intelligence, or industry research.